**Q: My understanding is that once I give Claude Code Action a prompt in the workflow file, it runs without anyone having to mention @claude. Correct?**

Yes. Supplying a `prompt` input automatically puts Claude Code Action into Automation Mode, also called agent mode. In that mode the trigger can be any GitHub event, provided the `prompt` input is present, and the action executes directly with no `@claude` mention required. You don't select agent mode separately; the presence of `prompt` is what activates it. Keep in mind that this is described in the experimental features documentation of anthropics/claude-code-action, which says experimental features are unstable, unsupported for production use, and may change or be removed at any time.